**Where do I find the two Service names for the `gateway` block? I'm at the final step of the egress gateway install for self-hosted Claude Managed Agents on Kubernetes.**

Run `kubectl -n cma-server get svc`. It lists the server's two Services, which a new install names `cma-server` and `cma-server-egress`. Use whatever names it prints.

This step switches the sandboxes over. In `cma-values.yaml`, change `egress.mode` to `gateway` and add the block, keeping your other `egress` values:

```yaml
egress:
  mode: gateway
  gateway:
    serviceIP: 34.118.224.53   # the address that you chose
    serverService: cma-server
    serverEgressService: cma-server-egress
    apiServerCIDRs:
      - 203.0.113.10/32        # the cluster's API endpoint
```

Then run `helm upgrade cma kubernetes/chart --namespace cma -f cma-values.yaml --wait`.